An append-only log of every model call, tool call and result can link two components that do not run together: the harness that calls Claude, and the sandbox in which code is executed. Anthropic calls this log the session and describes the separation as decoupling "the brain from the hands." It is the architecture of Claude Managed Agents, and Anthropic presents it as the answer to problems caused by running a harness in the same container as its filesystem.